`error_max_structured_output_retries` results became more informative in version 0.3.260 of the Claude Agent SDK for TypeScript. That version changed them to append the last error from the StructuredOutput tool. It also changed validation errors to name the offending key, the allowed values, and the actual length or count, which gives a developer concrete details about why the structured output was rejected.